Yesterday the brewer-turned-developer at a craft brewery could update his batch-planning agent with Terraform. This morning he signed in again with `--scope org:admin` to create a workspace, and the same login no longer suits his agent, environment and vault.

He assumed the admin scope was added on top of what he had. For the Anthropic Terraform provider on the Claude API, `--scope org:admin` replaces a login's default scopes, and Claude Managed Agents resources need a login with those defaults. Signing in without that option gives him a login that suits them.

The same narrowness applies when he later moves the job to an automated pipeline that uses a federation profile. The federation rule behind the profile must carry `workspace:developer` to manage Managed Agents resources. No other scope works, `org:admin` included. He keeps the `org:admin` credential for organization resources such as the new workspace.